A site reliability engineer builds a nightly job that alerts the team whenever someone changes Claude's settings in a Slack channel. It compares timestamps, and it sometimes fires when no setting looks different.

The timestamp involved is `updated_at`, returned for each channel by the `anthropic_beta_claude_tag_slack_channels` data source in the Anthropic Terraform provider. It is the time Claude Tag's record of the channel last changed. It moves on every change to a setting, but it can also move when something that no response holds changes. A later `updated_at` therefore says to read the channel again; it does not prove that a setting changed. The engineer's job should reread the channel and compare its `settings` before alerting.

There is also a gap in the other direction: attaching or detaching a Bundle does not by itself move `updated_at`, so the timestamp cannot be relied on to reveal that event.